Return strings for `delete`, the removal command of the Claude API memory tool, come in one success form and one error form. Your application runs the deletion and places the text in a `tool_result` block. The first line below confirms removal. The second applies when no file or directory exists at the path. Both are recommended wordings; Claude reads whatever text the result contains, so an application may return different strings if it needs to.

```text
Successfully deleted {path}
Error: The path {path} does not exist
```